# A conversation about upgrading an agent that has an advisor

Two engineers discuss a Claude Managed Agents (beta) agent that reviews pull requests. The agent consults an advisor, a second model, and their dashboard displays the advice it receives.

**Ines:** I tried the new model on our test copy, and the API returned a 400 error.

**Tomas:** Did you check whether it pairs with the current advisor? After an update, the agent's model and the advisor's model have to be a valid pair. If they aren't, you change the advisor's model in the very update that changes the agent's model.

**Ines:** Do I resend the whole `multiagent` block for that?

**Tomas:** Look at its type on the retrieved agent. Ours is `multiagent_20261001`, so you send the block's `type` and its `advisor` setting and nothing more. The other settings in the block stay as they are. A `coordinator` block would need to be sent whole.

**Ines:** Then I'll pick any advisor that pairs.

**Tomas:** Consider the dashboard first. With certain advisor models, our client would see only a placeholder, even though the agent itself reads the complete advice. The new model might pair with nothing but such an advisor. Since our code reads the advice, we should check how consultations work before touching either model.

**Ines:** Once we've decided, I'll run the update against production from a script.

**Tomas:** Production is managed with `ant apply`, so the new `model` object belongs in the agent's file. If the agent is updated some other way, the next `ant apply` refuses to run.

**Ines:** So I confirm the pairing, check what the dashboard will receive, and edit the file.